A media planner likes the analysis he gets by asking Claude about campaign data, but his clients want something they can pass around and mark up, and he wishes he did not have to ask every time. Supermetrics had addressed the first wish by the time of Anthropic's case study: Supermetrics Studio, then a recent release, turns that analysis into something clients can share and edit. The second wish matched what Supermetrics described as its next step, which was still planned at that point. Customers would be able to monitor performance across every channel, form recommendations and act within guardrails the marketer sets, instead of Claude waiting to be asked. Co-CEO Mikael Thuneberg called it "the expansion from insight to action we've been building toward."